"What would a guest actually see, and what would I see?" asks the owner of two small city hotels, sitting beside a developer friend who has cloned Anthropic's anthropics/commerce-agents repository.

The ACME Travel example in that repository has two surfaces, and each answers one half of the question. The storefront is the traveler's side: it quotes searches for specific dates, lays a trip out day by day, and books the nights that were planned. The merchant portal is the supplier's side, the one the hotel owner cares about. It shows a weekly occupancy calendar, stages rate moves for a chosen date window, and applies a staged move from its preview card. Both surfaces work over one date-bound catalog of stays, flights and experiences, so the guest's view and the owner's view describe the same inventory of the made-up ACME Travel company.